An Unreal app may show the Zoom meeting interface and still fail to get into the meeting. In that case the values passed for joining are the suspects: the meeting data may be invalid, or the password field, the role or the ZAK, which host start flows use, may be wrong. The fast decision tree of the Meeting SDK Unreal 5-Minute Preflight Runbook, part of the partner-built Zoom plugin in Anthropic's knowledge-work-plugins repository, gives this diagnosis as its second branch.